**AGRI and its Claude connector**

AGRI is a farm-management platform that runs in the cloud. Agricultural operations across Latin America use it to keep costs, labor tasks (faenas), harvest, irrigation, warehouse and payroll in one place.

The Claude marketplace lists a connector for this platform under the name agri-mcp.tcit.cl. The connector lets Claude work directly inside a user's AGRI environment. Its listing summarizes the areas of farm operations it manages as labor tasks, harvest, irrigation, inventory, purchasing and cost reports.

Access depends on the person who connects. An AGRI account is required. Every action runs with the permissions of the connected user and is scoped to that user's tenant, so Claude acts as that user would and within the same boundary.

Reporting is one of the connector's functions. It runs six kinds of AGRI operational reports:

- salary
- product consumption
- phytosanitary
- cash flow
- paddock performance
- cost per kilo

Because Claude can run these reports itself, a user can put a question in ordinary language. The listing's own example is "what did this paddock cost per kilo this season?" According to the listing, the answer comes from live data instead of an export.